Impact Updates and Team are two of the six data scopes that a user can grant to Claude on the consent screen of the Find Your Great connector. Impact Updates covers stakeholder updates about the user's work and the status of those updates. Team covers members, teams, and how work connects to business outcomes. Access through both scopes is read-only.